**Troubleshooting: `ant` requests go to `api.anthropic.com` instead of a self-hosted Claude Managed Agents server**

**Symptom.** You logged in to your self-hosted Claude Managed Agents server with `cma-server-admin login`, which created the `ant` CLI profile `cma-server`. You passed or activated that profile, yet a request went to `api.anthropic.com`.

**Cause.** The terminal has no `ANTHROPIC_BASE_URL`. When that environment variable is missing, the profile doesn't guarantee the destination, and `ant` can send the request to `api.anthropic.com`. Two cases show how this happens:

- The `ant beta:worker` commands pay no attention to `--profile`.
- After `ant auth logout`, the other `ant` commands no longer use the active profile.

**What was sent.** Everything in the misdirected request traveled with it, including any key, secret, or other data.

**Fix.** In the terminal that you reserve for this server, set the variable to the URL that you used for `login`:

```bash
export ANTHROPIC_BASE_URL=https://cma.example.com
```

Once it is set, `ant beta:worker` commands arrive at your server. With other `ant` commands, add `--profile cma-server` to use the profile. If the problem returns in a terminal that you just opened, run the export there as well, because every new terminal needs the command.

**Cleanup.** Work out whether a worker ran while the variable was unset. If a worker sent its environment key to `api.anthropic.com`, replace that key.

**A related mistake.** Keep Claude Code and `docker compose` out of the terminal where you exported the variable. Both read `ANTHROPIC_BASE_URL` too, so run them somewhere else.